`contact_center_sms:master` and `contact_center_voice_call:master` are classic Zoom OAuth scopes for Zoom Contact Center that view sub accounts' data. The first views a sub account's SMS log information through List SMS logs. The second views a sub account's voice call information through List voice call logs. List SMS logs is also associated with `contact_center_sms:read:admin`, described as "View all contact center SMS log information". These entries are in `classic-scopes.md`, the OAuth reference of the Zoom plugin in anthropics/knowledge-work-plugins.